An IT administrator at a school keeps an inventory of every add-on that staff connect to their AI assistant, and he records the exact name of each action it exposes. The bursar has asked to use a payroll add-on, so he needs those names for his sheet. The add-on is the Zoho Payroll MCP connector on Claude's marketplace, which, according to its listing, lets AI assistants manage payroll processing and employee compensation using natural language. The listing names four tools:

```
ZohoMCP_executeTool
ZohoMCP_getFeatures
ZohoMCP_getSchema
ZohoMCP_listTools
```

All four names begin with the prefix `ZohoMCP_`. The administrator copies them exactly from the Tools list at claude.com/marketplace/plugins/zohopayroll and enters four rows under Zoho Payroll.